**Where do I control what streams during thinking?**

*I've been hunting for a top-level switch on my Claude API request that picks what the client receives while the model reasons. Can't find it.*

Look inside the thinking configuration: the field is called `display`. It decides what is streamed while the model is thinking, and there are three kinds of outcome.

- Nothing readable streams. Thinking still runs in full, but the final text can start sooner.
- A readable summary streams, which fits a chat interface. On some models it arrives only when thinking ends.
- Short progress notes stream, written between tool calls, which fits an agent interface. Only some models write these.

Check the thinking documentation for the accepted values, the supported models and the defaults before you set it.